A user profile event in organization webhooks (Claude API beta, delivery not live) is sent only after the profile shows the change it reports. Retrieving the profile in response therefore gives you that change or a later one. Take `user_profile.enforcement_action_resolved`, which marks the end of a restriction or ban: once it has arrived, the resolved action no longer appears in `enforcement_actions`, the profile's list of open actions.